Once an Institutional Review Board (IRB) receives an investigator's report of an unanticipated problem, a further reporting period begins, with its length to be set by policy. Within it, every unanticipated problem should reach three recipients: the Office for Human Research Protections, the supporting agency head (or designee), and appropriate institutional officials as the institution's written reporting procedures require. This step appears in the example timeline of Section 8.4.2 in the NIH/FDA clinical trial protocol template packaged with Anthropic's clinical-trial-protocol skill.